**Send Events (Amazon Bedrock, beta)**

Send Events is the beta Claude API endpoint that delivers events to a Managed Agents session on Amazon Bedrock. Its route is `POST /anthropic/v1/sessions/{session_id}/events`, where the path parameter `session_id` names the session that receives the events. The `anthropic-version` and `anthropic-beta` headers are optional. The body carries an `events` array of up to 1000 entries, which the session applies in order.

```bash
curl https://bedrock.$AWS_REGION.amazonaws.com/anthropic/v1/sessions/$SESSION_ID/events \
    -H 'Content-Type: application/json' \
    -H 'anthropic-version: 2026-10-21' \
    -H 'anthropic-beta: managed-agents-2026-04-01' \
    --aws-sigv4 "aws:amz:$AWS_REGION:bedrock" \
    --user "$AWS_ACCESS_KEY_ID:$AWS_SECRET_ACCESS_KEY" \
    -H "x-amz-security-token: $AWS_SESSION_TOKEN" \
    -d '{
          "events": [
            {
              "type": "user.mcp_elicitation_response",
              "mcp_elicitation_id": "sevt_...",
              "response": {"type": "accept"}
            }
          ]
        }'
```